Seeing who will get access before the access is granted is the purpose of a prompt that Claude Enterprise admins encounter when enabling certain Claude Code features. The prompt names the custom roles holding the relevant permission and requests confirmation. According to Anthropic's changelog on claude.com, it appears when either Claude Code cloud sessions or Remote Control is turned on in admin settings.